**Drive-through orders with no pause up front**

Customers at a burger chain's drive-through notice every delay, so the developer wants Claude Sonnet 5.5 to act on an order without reasoning first. Sending `thinking: {"type": "disabled"}` to the Claude API fails, with a message beginning:

```text
To turn thinking off on this model, send "thinking": {"type": "between_tools"} instead of {"type": "disabled"}.
```

On Claude Sonnet 5.5, `between_tools` is the value that turns off up-front thinking, and it must be sent at `high` effort or below:

```json
{
  "thinking": {"type": "between_tools"},
  "output_config": {"effort": "high"}
}
```

The value belongs to this one model. Any other model returns a 400 `invalid_request_error` that starts with `"thinking.type.between_tools" is not supported for this model.` If the chain routes orders elsewhere, those requests should omit `thinking` or send a value that the other model accepts.